**Redirect URIs for Claude's OAuth flow**

A redirect URI is the callback address an authorization server returns to during OAuth sign-in. An MCP (Model Context Protocol) server that uses OAuth with Claude must allow this one for the hosted Claude surfaces, such as claude.ai and Claude Desktop:

```
https://claude.ai/api/mcp/auth_callback
```

Claude Code is handled differently. For it, the server must allow a loopback redirect.